Floating-point output from old and new code can be compared with an allowance for numeric differences, provided the tolerance is one that has been declared and justified. The comparison result lists the masks and the approvals. This is how comparison works in version 1.0.0 of code-modernization, the Claude Code plugin for legacy codebases published in anthropics/claude-plugins-official.